**How far does the Bedrock data retention setting reach: one model, one project, or everything?**

It works at the account level, region by region. On Amazon Bedrock, the data retention setting applies across your whole AWS account in each region where you have set it. A project can also hold a setting of its own.

The practical effect is that turning retention on for one model's sake carries over. Suppose it was enabled in a region so that your team could call Claude Fable. Prompts and responses for Claude Opus 5.6 in that region are then retained too, unless Anthropic or AWS has confirmed that your account can use Claude Opus 5.6 with zero data retention.